**Design note: what enabling Claude fast mode changes and what it leaves alone**

Fast mode is an opt-in speed setting on Claude Platform. It runs the same model, with no change to intelligence or capabilities, and produces up to 2.5x more output tokens per second at premium pricing. This note separates the parts of a Messages API integration that stay fixed from the parts that vary by deployment.

**Fixed: the endpoint and retention eligibility.** Fast requests go to the same Messages API endpoint as standard ones. Zero data retention, abbreviated ZDR, therefore holds regardless of the speed setting. Fast mode is ZDR eligible, subject to the restrictions on Covered Models, and it is eligible for HIPAA readiness as well. The applicable endpoint for both is `/v1/messages` with `speed: "fast"`.

**Variable: how a request opts in.** On the Claude API and both Google Cloud platforms, the request sets `speed: "fast"`. Microsoft Foundry is the exception. There, fast mode has separate model IDs ending in `-fast`, the client calls a deployment of such a model, and `speed` is left out.

**Variable: access and headers.** Claude Opus 5 needs the most setup. Its fast mode is a research preview, the account manager is the contact for access, and Messages API requests must include the `fast-mode-2026-02-01` beta header. No other model is listed as requiring that header.

**Variable: where a model can run fast.** Claude Opus 5.6 has fast mode only on Claude Models on Google Cloud, in both the Anthropic managed and Google managed forms. A configuration should therefore record platform and model together before turning fast mode on.